A wine importer wants every product page in its catalog compared with the producers' technical sheets. One agent works through them too slowly, but the developer fears an open-ended bill if many agents share the job.

Cross-checking is one of the example jobs for dynamic workflows in Claude Managed Agents (beta), along with audits, migrations and deep research. The agent writes a program that runs many agents in phases and combines what they return. This suits work with many pieces, parallel work, and long tasks that should complete sooner.

The cost concern is real, because every agent in a workflow run uses tokens. A session budget caps the session's spend, and runs are included in the cap. Its amount is given in cents: "500" is $5, so a $40 limit is "4000". The agent's system prompt should also say when to use a run.